About ten seconds is how long Claude Code waits for output after its background service has accepted a request to open a background session. If nothing comes through in that window, Claude Code concludes that the process responsible for relaying the terminal is unable to deliver output and gives up on the attempt. A user who ran `claude attach <id>` from the shell sees the cause printed before the command exits, and the wording names the condition, "Session isn't responding":

```text
Couldn't attach to <id> — Session isn't responding — `claude stop <id>`, then `claude attach <id>` restarts it (the conversation is saved).
```